A model can be tuned to do well on public benchmarks and still fall down when given real tasks, according to Vladislav Tankov, who said in August 2026 that this gap is much easier to detect using private code. To see whether benchmark scores carry over to real work, his company runs a big evaluation pipeline with large eval sets drawn from private repositories, its own monorepo among them. That company is JetBrains, where Tankov is CTO.